A workload of 50,000 tokens takes 55,000 tokens out of an organization's committed capacity on Claude Platform when its inference is restricted to the US. Pricing multipliers affect burndown rates (prompt caching is another example), and the multiplier for US-only inference is 1.1x on Claude 4.6 and later models. Holders of a Priority Tier commitment should therefore count each token sent with `inference_geo: "us"` as 1.1 tokens of committed TPM.